**One install of our Claude Enterprise MCP tunnel has been stopped for weeks. Can I leave it off the CA inventory before removing a different install?**

Include it. The first removal step is to print and record the certificate authority (CA) fingerprint of each install of the tunnel, and that covers stopped installs as well as installs that share a cluster or host. On Helm, print with each install's own name and cluster context. On Docker Compose, use each install's own deployment directory. An added host, meaning a Compose host that joined after the first one, uses its first host's CA, so write down for it every fingerprint of the first host whose certificate it uses. You rely on this list later, when you decide which CAs an Owner may revoke.